The Make plugin for Claude leaves what it builds open to review, according to its Claude marketplace listing. The listing says that everything stays visible in Make's visual landscape, its phrase for the visual view in Make, so a user can inspect an automation or AI Agent created from Claude and change it at any time.